`awsCredentialExport` is a Claude Code setting that names a shell command of your own. The command prints AWS credentials as JSON, and Claude Code uses them to call Amazon Bedrock, so the credentials don't have to live in your `.aws` directory. The value is a string holding a shell command line, and any settings file accepts it: user, project, local or managed. By default the key is unset, and Claude Code relies on the ambient AWS credential chain.

```json
{
  "awsCredentialExport": "/bin/generate_aws_grant.sh"
}
```